**Briefing for a team lead: requirements for a Zoom Video SDK app in Flutter**

*Basis.* The requirements here come from the Flutter setup guide in the Video SDK skill of the Zoom plugin. That plugin is partner-built for Claude and lives in Anthropic's knowledge-work-plugins GitHub repository.

*What must be in place.* The guide names three core prerequisites. One concerns tooling: Flutter and Dart have to be compatible with the version of the wrapper, the Flutter package for the SDK. Another concerns the platforms: native setup on iOS and Android has to line up with the package's expectations. The third sits outside the app, as a backend service that generates Video SDK JWTs (JSON Web Tokens).

*Security rules.* The guide's security baseline also has three items. The SDK secret is never embedded in the app bundle. Session tokens are short-lived and issued on the server side. All session join parameters are validated before the SDK call is made.

*Android host app.* The app module needs a `minSdk` of 28 or higher. Runtime permissions are required for camera and microphone, and for Bluetooth connect where that is applicable.

*Diagnosing startup.* The SDK is started in Dart with `await zoom.initSdk(InitConfig(domain: 'zoom.us', enableLog: true));`, where `zoom` is created by `final zoom = ZoomVideoSdk();`. Should that call fail and give no clear error string, the guide advises putting `PlatformException` handling around `initSdk`. Three values from the exception should then be surfaced in the UI logs: `code`, `message` and `details`.